# Design note: a tracking table for Message Batches

**Context.** Our service submits groups of Messages API requests to Claude Platform through the beta endpoint `POST /v1/messages/batches`. We want one database row for every submission.

**Columns.** A successful call returns a `BetaMessageBatch` object with `type`, `id`, `archived_at`, `cancel_initiated_at`, `created_at`, `ended_at`, `expires_at`, `processing_status`, `request_counts` and `results_url`. We keep nine of the ten. `type` is dropped because its value never varies from `"message_batch"`.

**Required times.** `created_at` and `expires_at` arrive as RFC 3339 datetime strings and become non-null columns. The first is the creation time. The second is the deadline, 24 hours later, at which the batch will expire and stop processing. Our scheduler reads `expires_at` directly and does not compute its own deadline.

**Optional times.** `cancel_initiated_at` and `archived_at` allow null. A value in `cancel_initiated_at` appears only if cancellation was initiated for the batch. A value in `archived_at` tells us when the batch was archived and its results became unavailable, so the download step skips any row where it is set.

**Failed submissions.** A rejected call goes to a separate table with the HTTP status and the value of `error.details.error_code`. The codes specific to this endpoint are `claude_code_key_creator_not_member`, `cmek_key_disabled`, `organization_on_hold` and `workspace_human_review_disabled` under HTTP 400, `linked_billing_required` under HTTP 403, and `enforced_spend_limit_reached` under HTTP 429. General HTTP errors can occur too, so the code column is free text that permits null.